**Q: A remote screen share shows up fine in my Zoom Video SDK Windows app at first, but then it doesn't update. I only subscribe when the share begins. What should I change?**

Subscribe on resume as well. For a share that doesn't update, the Zoom plugin's screen share guide (anthropics/knowledge-work-plugins) gives the cause as not handling the Resume status, which `onUserShareStatusChanged` reports when a paused share continues. Its solution is to subscribe on both `ZoomVideoSDKShareStatus_Start` and `ZoomVideoSDKShareStatus_Resume`. The guide's Canvas API example lets the two cases fall through to one helper method of its delegate class, `SubscribeToShare`:

```cpp
switch (status) {
    case ZoomVideoSDKShareStatus_Start:
    case ZoomVideoSDKShareStatus_Resume:
        SubscribeToShare(pShareAction, userName);
        break;
}
```

Here `status` comes from `pShareAction->getShareStatus()`.